Read and Write Apple Notes carries Apple's name in its title, but the extension has no affiliation with Apple Inc. and no endorsement from the company. Its listing in the Claude marketplace on claude.com puts it this way: "It is not affiliated with or endorsed by Apple Inc." The extension lets Claude create, read, update and list notes in the macOS Notes app.